**We shipped three things this sprint: a per-user line in the system prompt, a feature that condenses old chat messages, and tools loaded from a plugin registry. Could any of them hurt our Claude cache hit rate?**

All three could, and they match the usual ways working prompt caching breaks on the Claude API. The cache is a prefix match on exact bytes, so a change anywhere invalidates everything after it.

- A new dynamic field in the system prompt changes bytes near the start of the prompt.
- A feature that rewrites conversation history alters messages that earlier requests cached.
- A tool list that is no longer deterministic changes the very first part rendered, since the order is `tools`, then `system`, then `messages`.

None of these raises an error. Check `usage.cache_read_input_tokens` on repeated requests after the release.